# Handover notes: a multi-host Docker Compose MCP tunnel

You are inheriting a Claude Enterprise MCP tunnel that runs on Docker Compose on three machines: `alpha`, the first host, and `beta` and `gamma`, which were added later. Every command runs in the install's deployment directory.

**Setup belongs to `alpha`.** Running setup on `beta` or `gamma` can add a second certificate authority (CA) to the tunnel and overwrite that host's certificate.

**Protect `data/`.** The setup component writes its CA and the proxy's server certificate there, and it keeps a CA that it finds there. That CA can already be on the tunnel, so don't clear the directory before a rerun.

**Two ways to run setup.** Run it only when a step or fix tells you to. When setup needs no token, as with your own CA, this is enough:

```bash
docker compose run --rm -T setup
```

When it needs one, or an Owner has issued you a new setup token, use the prompting form. Nothing is stored beforehand on Compose.

```bash
(
  printf 'Setup token: '; read -rs API_TOKEN; echo
  export API_TOKEN
  docker compose run --rm -T -e API_TOKEN setup </dev/null
)
```

Look for `init completed successfully` at the end of the log.

**Counting CAs.** Before anyone revokes a CA, print the CA fingerprint of every install of the tunnel, each from its own deployment directory. Stopped installs count, and so do installs that share a host. `beta` and `gamma` use `alpha`'s CA. If the tunnel also has a Helm install, query it with its own name and cluster context.

On a research preview tunnel, these notes hold only from release 3.0.0.